**Code review: a "shrink history" step in a Claude API agent (Python)**

```python
def shrink(messages):
    for m in messages[:-2]:
        if m["role"] != "assistant":
            continue
        m["content"] = [b for b in m["content"] if b["type"] != "redacted_thinking"]
        for b in m["content"]:
            if b["type"] == "thinking":
                b["signature"] = b["signature"][:256]
    return messages
```

**Filtering older turns.** Sparing the last two messages doesn't help. A thinking block that is dropped from a run, edited, or moved in any assistant turn causes the 400 "`thinking` or `redacted_thinking` blocks in the latest assistant message cannot be modified." Return every assistant turn untouched, with its `redacted_thinking` blocks.

**Slicing signatures.** A shortened, altered, or empty signature yields "messages.{i}.content.{j}: Invalid `signature` in `thinking` block". Keep all of it. When streaming, have the SDK's helper assemble the message so that `signature_delta` survives.

**Planned follow-ups in the description:**

- *Pruning old tool calls.* An async tool call that was still running during compaction at a token threshold has to remain in `messages` as is, along with its latest result. Later results go in new blocks. Editing or deleting the call is one cause of the error containing `The block is bound to a different conversation`.
- *Tagging thinking for prompt caching.* `cache_control` on a thinking block returns `messages.{i}.content.{j}.thinking.cache_control: Extra inputs are not permitted`. Tag a subsequent block, which caches the preceding thinking too.
- *Resending cut-off turns.* If the request closes with an assistant message that ends in thinking, expect "messages.{i}: The final block in an assistant message cannot be `thinking`." Append a `user` message, or discard the cut-off message and retry with a larger `max_tokens`.